Four colleagues from an accounting office are planning a weekend away, and they cannot agree on an activity. One hikes, one rides a road bike, one is training for a long run, and one wants off-road trails for his mountain bike. The organizer would like Claude to find options for all of them, preferably routes that come from a checked collection.

The komoot connector in the Claude marketplace covers all four interests. It lets Claude find hiking, cycling, running and mountain biking routes, and these routes come from komoot's community-verified route library. The organizer adds the connector with "Add to Claude" on the komoot listing, names the place where the group will stay, and asks for each kind of route near it. The connector's tool for routes is `find_routes_by_location`.